# Decision guide: where Claude can send a file, and how large it can be

This guide covers Claude Desktop on 3P with `mcpFileUploadsEnabled` set to `true`. The destination must be a server in `managedMcpServers`, the list of connectors that an administrator deploys. The Google and Microsoft rows need Claude Desktop 20.10192.0 or later, and they take effect as soon as a device updates if the key is already `true`.

| The user wants to | Server to deploy | Limit |
| - | - | - |
| Attach files to an email or a draft | Google's Gmail server | 10 MB a file, 23 MB an email |
| Put a file in Google Drive | Google's Drive server | About 7 MB a file |
| Save to OneDrive or SharePoint | The remote Microsoft 365 connector that Anthropic hosts | 10 MB a file |
| Save to OneDrive or SharePoint through the organization's own server | A server with Anthropic's `sharepoint_upload_file` or `sharepoint_update_file` tool | 10 MB a file |
| Send to another `http` server that supports file exchange | That server | 499 MB a file, in 19.56994.0 or later |

**If Google traffic runs through your gateway**, Claude can still send files to the Gmail and Drive servers behind it, provided that the gateway passes on the names and descriptions of Google's tools.

**If the files total more than 23 MB**, they don't fit in one Gmail email, even when each is under 10 MB. Three 9 MB attachments come to 27 MB, which is over the limit.

**If the files travel the other way**, saving has its own limits. In 19.56994.0 or later, each saved file can be up to 500 MB. In 20.12914.0 or later, a Code session can save up to 1,000 files from one call, each up to 5 GB and up to 50 GB together.